**Q: Self-employment tax formula in the tax-season-organizer quarterly example?**

Annualized net profit × 92.35% × 15.3%. The tax-season-organizer skill in Anthropic's Small Business plugin shows this in two moves in its 2025 worked example: multiplying by 92.35% gives the self-employment (SE) base, and the 15.3% rate is applied to that base.

```
SE base:   USD 142,000 × 92.35%  = USD 131,137
SE tax:    USD 131,137 × 15.3%   = USD 20,064
```

One condition sits behind the rate. The example gives the Social Security cap as USD 176,100 in its 2025 scenario, and the full 15.3% applies there because the fictional sole proprietor's figures do not hit that cap.